Tired of rotating credentials, the developer of a vending-machine restocking planner produced an identity token with no timestamps in it, hoping it would never go stale. Anthropic won't trade it for Claude API access.

Workload Identity Federation exchanges an identity provider's JWT for a short-lived Anthropic access token, and it requires two time claims in that JWT. The issued-at claim, `iat`, must be present and must not lie in the future. The expiry claim, `exp`, must be present and must lie in the future.

Machines rarely agree on the time exactly, so Anthropic applies a 30-second leeway to `exp`, `nbf` and `iat`. An issuing clock that runs 20 seconds fast fits within that margin, while one that runs two minutes fast does not. A JWT whose `exp` is past the skew window gets `401 authentication_error`.